Drata is a plugin in the Claude marketplace, listed at claude.com/marketplace/plugins/drata. Its tagline on that page reads "Agentic Trust Management on demand." The listing carries an "Add to Claude" link, which is how the plugin can be added to Claude. Beneath the tagline, the page describes Drata's MCP (Model Context Protocol) server and names the tools that the plugin provides.